Tracing what an agent learned, and where the lesson came from, is possible because updates to its memory are surfaced as session events. Developers see those events in the Claude Console. Anthropic included this view of memory updates as part of the built-in memory feature for Claude Managed Agents.